Learning Claude Managed Agents without typing the code by hand is the approach of one workshop in Anthropic's anthropics/cwc-workshops repository on GitHub. For each part, a learner pastes a single prompt, lets a coding agent write everything, and afterwards talks to the resulting agent. Guidance for that coding agent lives in an AGENTS.md file, which tells it: "You write everything; they paste one prompt per part and then talk to the agent you built." The workshop is called "Ship Your First Managed Agent" and sits in the `ship-your-first-managed-agent` directory.